To ask one follow-up question about a finished soil analysis report, a farm advisory app creates a fresh session and pastes the entire report into it. The developer assumed that a graded job closes its session for good.

That workaround is unnecessary in Claude Managed Agents (beta). The report was an outcome, a task defined by a `user.define_outcome` event and scored against a rubric by a separate grader. After an outcome reaches a terminal result (`satisfied`, `max_iterations_reached`, `failed` or `interrupted`), the session is reusable.

When a grower asks why one field needs more lime, the app continues conversationally by sending a `user.message` to the same session. When the grower wants a fertilizer schedule as a new deliverable, the app sends another `user.define_outcome` there instead. The session retains its history across chained outcomes.